**Q: I assumed `resolution` would be a plain string like "approved" once a spend limit increase request goes through. Is that where I read the outcome?**

In Anthropic's example response for the Claude API's beta Get Spend Limit Increase Request endpoint, `"approved"` is the value of `status`. The `resolution` field is an object. The relevant fields, excerpted:

```json
{
  "created_at": "2019-12-27T18:11:19.117Z",
  "period": "daily",
  "resolution": {
    "type": "decision"
  },
  "resolved_at": "2019-12-27T18:11:19.117Z",
  "status": "approved"
}
```

So the example request has a `period` of `"daily"` and a `resolution` whose `type` is `"decision"`. Both `created_at` and `resolved_at` are timestamp strings, here sharing the sample value `"2019-12-27T18:11:19.117Z"`.